**Seeing sessions that run elsewhere**

To view your cloud sessions, or the ones running on another of your machines, among the sessions Claude can message, the Claude Code session you are using has to be connected to Remote Control. A row marked `Remote Control` stands for a session on a different machine, and a status of `offline` on that row means it has lost its Remote Control connection. These rows are part of the output of the `/list-agents` command.